Six skills travel with the Claude Code plugin for Claude for commerce, an open-source blueprint for shopping and merchant agents. Their subjects are the architecture, prompt caching, UI as tools, trust and safety, evals, and merchant operations. Each loads whenever a Claude Code conversation matches it. They sit beside the plugin's four commands and are separate from the five skills that the shopping agent and the merchant agent each have.